Up to 20 saved agents can be made available to the plans that drive workflow runs in Claude Managed Agents, where a plan is a program written by the agent. If the developer supplies nothing, the value is null and no predefined agents are available; an empty list has the identical meaning. The field that carries this list in `BetaManagedAgentsMultiagentWorkflowsEnabledParams` is `predefined_agents`:

```
predefined_agents: optional array of BetaManagedAgentsMultiagentPredefinedAgentParams or null
```